A monitoring dashboard for a Claude agent can show no dropped thinking blocks while blocks are in fact being dropped. Drops are silent unless a particular beta is active, because only then does the response include the `input_transformations` field that lists them. Silence is thus no evidence of a clean history. Before trusting such a result, confirm that the platform actually received the name `thinking-binding-controls-2026-08-01`.

```http
anthropic-beta: thinking-binding-controls-2026-08-01
```